**Scapegoat: eight gates and four hooks**

Scapegoat is a plugin in the Claude marketplace whose listing opens with the phrase "Consistent code for Claude." According to that listing, every task passes through eight gates, and the plugin enforces hard lines, meaning rules that a change must not cross. "Test first" and "nothing silent" are the two examples it names. The stated aim is that the same nitpick is never said twice.

The gates belong to the plugin's component of the same name, `scapegoat`, which the listing describes as holding every change to the owner's standard. A gate is a stage that a task has to pass, and the component runs the eight in a set order. The first seven are:

1. mandate
2. evidence
3. precedent
4. proof
5. substance
6. ripples
7. diff

Mandate therefore comes first, proof is fourth, and diff is the last of these seven, with one further gate completing the eight.

Scapegoat also uses four hooks. A hook is a piece of the plugin that runs at a defined moment, and each of the four is tied to a different one. `SessionStart` runs when a session starts, and `SubagentStart` runs when a subagent starts. `PreToolUse` runs before a tool call. `Stop` runs when Claude finishes responding. Two of the hooks thus fire at beginnings, one fires ahead of a tool call, and one fires at the end of a response.